**`sessionStatusLine` key**

`sessionStatusLine` is the configuration key that turns on the status line in Claude Desktop on third-party (3P). The status line is one line of an organization's own text above the message box, printed by a program installed on the user's device. Until an administrator sets this key, the feature is off. It also has a minimum version: Claude Desktop 4.4212.0 or later.

```json
{ "sessionStatusLine": { "command": "/opt/example/bin/status-line" } }
```